**Exemptions from the February 16, 2027 plan mode change**

Claude Code's February 16, 2027 change (v2.1.348 or later) lets permission prompts replace the auto mode classifier's review in some plan mode sessions. Unless you enter plan mode from `dontAsk` mode, it doesn't apply when:

* You enter plan mode directly from auto mode
* Nothing can answer a permission prompt in your `-p` or Agent SDK run
* The session is a Desktop scheduled task that nobody has joined
* The session is a cloud scheduled task